**Q: I assumed the HealthEx connector in Claude was a tool for clinicians. Is it any use to me as someone with an autoimmune condition and three specialists?**

It's built for patients, and your situation is a close fit. The HealthEx connector, which brings your personal health records into Claude, is intended for people managing chronic conditions such as diabetes, heart disease or autoimmune illness, and for people coordinating care across several providers or health systems. It also suits anyone preparing for a procedure, follow-up or second opinion, working through a new diagnosis or confusing medical paperwork, or wanting clearer explanations of labs, imaging and notes. Proactive wellness users and biohackers who want deeper insight into their history are part of the intended audience too.